Before planning a Kubernetes rollout that connects Claude to MCP servers inside a cluster, check whether you have been granted access. The Claude Platform feature involved, MCP tunnels, has research preview status, so an access request comes first. Submit it at https://claude.com/form/mcp-tunnels, and then move on to installing the tunnel stack with Anthropic's Helm chart.